# Member questions about custom role permissions on Claude Enterprise

These answers are for members of a Claude Enterprise organization whose role is set to "Custom" and whose admins have configured connector or admin permissions.

**A colleague has a connector that isn't in my menu. Why?**
Blocked connectors don't appear in the connector menu. A connector is shown when at least one of its tools is granted to you.

**The connector is there, but Claude says it has no tool for my task.**
The specific tool may be blocked even though others are granted. When asked to use a blocked tool, Claude reports that it has no tool for the task. In connector settings, such a tool is grayed out with "This tool is not enabled for your role. Contact your administrator."

**Why can't I choose "Always allow" for a tool?**
Your role caps that tool at "Needs approval." The approval prompt in a conversation then appears without an "Always allow" option, and your personal approval menu in connector settings offers only "Ask" and "Never."

**I was given admin permissions, but most of organization settings is missing.**
That is the expected result. You see only the sections your admin permissions cover, and everything else is hidden from your settings.

**I can open a settings page but can't change anything.**
You have view access to it. View access shows pages as read-only, with the controls disabled.

**How can my admin see what I have?**
In Organization settings > Members, the "⋮" menu on your row has "View effective role," which lists your capabilities, admin permissions, and connectors with a "Granted by" label for each.